`--plugin-dir` and `--plugin-url` are two flags of the `claude` command in Claude Code. Each one loads a plugin for a single session and installs nothing, and each can be repeated on the same command line. Their typical users are plugin authors who want to test a plugin before publishing it. An administrator can reject both flags through the managed `disableSideloadFlags` setting.

```bash
claude --plugin-dir ./my-plugin --plugin-dir ./other.zip
```